Up to 2, up to 1, 0–1, then 0: those are the counts of scaffolds embedded in a below-level science worksheet's observation task, representation task, CER (claim, evidence, reasoning) task and reflection prompt. The four stages are named structured, guided, productive struggle and independent, and a header-level frame at the top of the worksheet remains acceptable for the CER task. This sequence is the below-level fade pattern in `references/science.md`, part of the `k12-lesson-differentiation` skill in anthropics/k12-teacher-skills.